The no-shortcut rule is the closing paragraph of the autonomy-and-safety sample prompt for Claude Opus 4.6. It tells the model what not to do when something blocks its progress:

```text
When encountering obstacles, do not use destructive actions as a shortcut. For example,
don't bypass safety checks (e.g. --no-verify) or discard unfamiliar files that may be
in-progress work.
```

Two examples are given: skipping a safety check, and throwing away files that the model doesn't recognize.